**Generative AI**

Generative AI is artificial intelligence that creates new content. That ability separates it from other types of AI, which only analyze what already exists. Claude Academy's "Generative AI fundamentals" lesson, part of the AI Fluency Framework Foundations course, introduces the concept through this contrast and then turns to large language models (LLMs) like Claude to explain how such systems work.